The `better` setting drives delta colouring in a hillclimb eval report. It sits on a `Metric`, the hillclimb/v2 `state.json` object for one grading criterion, so each criterion has its own direction. Two strings are accepted, and the field may be omitted:

```ts
better?: "higher" | "lower"
```

Omitting it is equivalent to `"higher"`. Use `"lower"` for a criterion on which a decrease is the improvement.